**One of our internal hosts accepts a `_method` parameter. Does my Agent Proxy hook need to care?**

It does. A request hook is the executable named `request` that the self-hosted Agent Proxy runs before Anthropic checks a request, and its rules need to match what the destination server routes on. When a host honors a `_method` parameter, write the rule to match how that particular server reads the parameter. Looking only at the method in the request line isn't enough for such a host. Find out how the server in question interprets `_method`, and have the rule for that host read it the same way.